`telegram-channel-group-post-brief` is a skill in the Telegram Posts Skills - Automations.app plugin, listed on the Claude marketplace. It plans or revises a brief for a Telegram message, meaning the plan behind the message. The skill chooses between a channel broadcast and a group discussion. It also settles on one audience, a purpose, a message format, and an appropriate participation or reading action.